# How to Look Up Zoom Video SDK for Unity Material Using the Zoom Plugin's Reference Map

This guide is for a developer building on the Zoom Video SDK for Unity with help from the partner-built Zoom plugin for Claude, which lives in Anthropic's `knowledge-work-plugins` repository on GitHub. The plugin's Video SDK skill includes a Unity Reference Map, a short file that lists Zoom's documentation URLs for Unity and the parts of the API that deserve attention.

**Step 1: Place your question in one of the four focus areas.** The map groups the Unity API into four areas to concentrate on. If the question concerns the SDK's main wrappers, it belongs under core SDK wrapper classes. A question about session context or initialization parameters falls under session context/init params. Audio and video helper questions go to the audio/video helper wrappers. For participant state or media state, the relevant area is the delegate/event interfaces.

**Step 2: Open the matching anchor.** For integration documentation, the map sends you to https://developers.zoom.us/docs/video-sdk/unity/. For the API reference, its index is at https://marketplacefront.zoom.us/sdk/custom/unity/index.html.

**A short example.** Suppose a Unity project needs to respond to participant and media state. Of the four areas, the delegate/event interfaces match that need. The API reference index on `marketplacefront.zoom.us` is the place to look up those interfaces, and the integration docs on `developers.zoom.us` are the map's other anchor for the Unity SDK.

According to the map's crawl summary, the API reference side accounted for 98 crawled pages, against 6 crawled docs pages, of which 5 markdown files were persisted.